**Records and retained data under Enterprise Frontier Safeguards**

Enterprise Frontier Safeguards (EFS), a beta feature set up in the Claude Console, involves three mechanisms that record or keep information. They differ in trigger and in scope.

*The Compliance API.* Accepting the EFS terms turns on the Compliance API, which starts recording activity. It turns on for the accepting organization and for any other eligible organization linked to the same Verification Portal (`portal.anthropic.com`) profile, and an organization linked after acceptance can get it too. In a Claude Console organization that has EFS, you can't turn it off yourself. It does not spread to that organization's parent organization or to the other organizations under the parent.

*Access Transparency.* This feature records Anthropic personnel access to the data it covers, and it can't be turned off once it is on. It turns on for one workspace at a time. On Claude Platform or Claude Models on Google Cloud (Anthropic managed), the triggers are turning on EFS, attaching a customer-managed key, or turning off Anthropic Human Review for the workspace. On Claude Platform on AWS, the triggers are turning on EFS for the workspace or attaching a customer-managed key. The Anthropic account team can tell you which organizations and workspaces have it.

*Copies of traffic.* After an organization gets access, workspaces configured to retain data may keep copies of API requests and responses, whether they use Anthropic-managed storage or your own bucket. Your team can read a copy only if you connect **Safety Case and Transcript storage** or if Anthropic flags the copy for your review. Later changes to workspace or organization settings leave the copies already kept in place.